**Our usage reports in Claude for Government return a 403 with `tenant_usage_keys_unavailable`. I'm the tenant administrator, so which switch in the portal do I flip to fix it?**

This code doesn't point to a switch in the portal. It means that Anthropic has turned tenant usage keys off for your tenant, so contact your Anthropic representative. Tenant usage keys are the beta keys that read usage and estimated cost across a tenant's organizations through the Analytics API. The error is easy to confuse with `tenant_usage_keys_disabled`, a 400 error that you fix yourself by turning on the **Tenant usage keys** setting under **Settings > Config** in the tenant admin portal. The 403 `tenant_usage_keys_unavailable` error needs the representative.